# How to Build an Ubuntu Image for a Zoom Meeting SDK Linux App

These steps follow the Meeting SDK Linux reference in the partner-built Zoom plugin (anthropics/knowledge-work-plugins), which builds a demo program called `meetingSDKDemo`.

**1. Pick the base image.** Start from `ubuntu:22.04` and set `DEBIAN_FRONTEND=noninteractive`, which prevents interactive prompts.

**2. Install dependencies.** One `apt-get` command adds the build tools, the X11/XCB libraries, graphics and GLib libraries, curl and OpenSSL packages, pkg-config and PulseAudio, the sound server.

**3. Copy and compile.** The project goes into `/app` and is built with CMake and make.

**4. Write the audio setting.** Create `~/.config/zoomus.conf` with a `[General]` section holding `system.audio.type=default`.

**5. Set the start command** to the compiled binary.

```dockerfile
FROM ubuntu:22.04
ENV DEBIAN_FRONTEND=noninteractive
RUN apt-get update && apt-get install -y \
    build-essential cmake \
    libx11-xcb1 libxcb-xfixes0 libxcb-shape0 libxcb-shm0 \
    libxcb-randr0 libxcb-image0 libxcb-keysyms1 libxcb-xtest0 \
    libdbus-1-3 libglib2.0-0 libgbm1 libxfixes3 libgl1 libdrm2 \
    libcurl4-openssl-dev openssl ca-certificates pkg-config \
    pulseaudio pulseaudio-utils \
    && rm -rf /var/lib/apt/lists/*
WORKDIR /app
COPY . .
RUN cd demo && cmake -B build && cd build && make
RUN mkdir -p ~/.config && \
    echo "[General]" > ~/.config/zoomus.conf && \
    echo "system.audio.type=default" >> ~/.config/zoomus.conf
CMD ["./demo/bin/meetingSDKDemo"]
```

**6. Prepare audio devices for headless operation.** The Dockerfile installs PulseAudio, while a separate script, `setup-pulseaudio.sh`, starts it and creates virtual devices. It launches the daemon with `pulseaudio --start --exit-idle-time=-1`, then runs `pactl load-module module-null-sink` twice: once with `sink_name=virtual_speaker` for a virtual speaker and once with `sink_name=virtual_mic` for a virtual microphone. The script writes the same `zoomus.conf` contents as step 4.